`.claude/commands/model-check.md` is a file in the anthropics/claude-cookbooks GitHub repository that defines a Claude command called `model-check`. Its front matter states the purpose in one line:

```yaml
description: Validate Claude model usage against current public models
```

The command applies that validation to a pull request. Claude reviews the changed files it is given, looks at how they reference Claude models, and checks those references against the models that are currently public.